Kwame freelances for several clients. He asks Claude Code for a cloud review of a pull request in a new client's private repository and is told his account has no view of it, though the code sits on his laptop.

The error `Your connected GitHub account can't see <owner>/<repo>` belongs to ultrareview, run as `/code-review ultra <PR#>` or `claude ultrareview <PR#>`. It means that the GitHub account connected to his Claude account can't read the PR's repository, so the cloud clone would fail. Claude Code refuses the launch without spending a free run or billing usage credits.

The usual causes are that the Claude GitHub app isn't installed on the owner, that the app wasn't granted this repository, or that a different GitHub account is connected. Web-connected accounts need the app for private repos. Before v2.1.248, Claude Code didn't check access before launch.